"Estimate cost" is all that a moving company's developer wrote to explain the quoting operation to an agent. A colleague asks how the agent could know that it covers local moves only.

For a custom tool in Claude Managed Agents (beta, header `managed-agents-2026-04-01`), an operation that your code runs at Claude's request, a very detailed description is by far the biggest factor in performance. Aim for three to four sentences, longer if the tool is complex. Cover what it does, when to use it and when not to, what each parameter means and changes, and any important caveats or limitations:

```json
"description": "Estimates the price of a local household move. Use it when a customer asks for a quote, and do not use it for interstate moves. The rooms parameter is the number of furnished rooms and determines the crew size. Packing materials are not included."
```